A Core Maintainer of the Model Context Protocol (MCP), Ingrid, lives in a time zone where the review meeting falls in the middle of the night. She worries that the few people who attend will accept a proposal without her.

The voting rules in MCP SEP-3398 (Release Cycle Updates, accepted 2026-10-14) address both concerns. A Core Maintainer vote runs for seven days, which lets people participate across time zones and gives anyone who missed the meeting a defined chance to vote. Acceptance requires a majority of the whole eligible group, so a small meeting turnout cannot carry a proposal.

The cost is that enough people must participate before each deadline, so Ingrid should cast her vote within the seven days. One exception applies: for emergency votes during hard freeze, the primary release manager may shorten the period after notifying all eligible Core Maintainers of the deadline and reason.